After a denial notice from Claude Code's auto mode, the next thing to find is the command or URL that the classifier stopped. One option is to locate the tool call in the conversation; a call that is cut short or collapsed into a summary line can be read in the transcript viewer, opened with `Ctrl+O`. Terminal users can instead highlight the action's row under **Recently blocked** in `/permissions`. For programmatic capture, the mechanism is a `PermissionDenied` hook.